`ProcessEnvironmentWork` is the IAM action on Claude Platform on AWS for processing work in a Claude Managed Agents environment. It authorizes five routes:

```text
GET  /v1/environments/{id}/work/poll
POST /v1/environments/{id}/work/{work_id}
POST /v1/environments/{id}/work/{work_id}/ack
POST /v1/environments/{id}/work/{work_id}/heartbeat
POST /v1/environments/{id}/work/{work_id}/stop
```

The poll route uses HTTP `GET`, yet `GetEnvironment` does not authorize it. A policy that grants `GetEnvironment` alone therefore leaves polling uncovered.